**How to trigger a TRES Finance report that tres-report-create does not list**

The tres-report-create skill in the TRES Finance plugin for Claude Code contains tables of known reports, but it treats the `availableReportTypes` GraphQL query as the source of truth: that query lists every report the organization supports, including ones absent from the tables. For a report with no row, Step 1b tells Claude not to guess and to discover the trigger from the live schema with the tres-mcp server's introspection tools.

1. Query `availableReportTypes` for the report's `exportType`, `entitiesType` and `llmDescription`.
2. Pick the trigger query from `entitiesType`. If that value is new or unclear, default to `transaction` for transaction, ledger or cost-basis reports, `organizationBalance` for balances or assets, and `internalAccount` for accounts or metadata.
3. Run `introspect(<query>)` to read the exact argument names and types.
4. Optionally, run `build_query(<query>)` for a canonical template with variables as arguments.
5. Run `validate_query` on the assembled query before executing it.
6. Trigger with the four export parameters (`exportFormat`, `exportName`, `currency`, `outputFormat`), adding timestamps only if the query exposes them.
7. Poll. If the report errors, apply the skill's error-to-fix table and trigger again.
8. On `DONE`, return the link and record the working recipe.

Recording has two parts. In the short term, Claude saves the trigger query, `exportFormat`, working variable types and any required filters with the MCP `memory` tool. For a durable record, it proposes a new row for the skill's tables, giving report name, `exportFormat`, trigger query and required params, and shows that proposal to the user so the skill stays current.